**Two surprises after slimming the responses**

The developer of a podcast guest-research agent switches Claude's web fetch tool to `web_fetch_20260318` and sets `"response_inclusion": "excluded"`. She expects fewer tokens and no page text anywhere. Token counts hold steady, and some guest biographies still arrive whole.

Both results are normal. The setting removes nested `server_tool_use` and result block pairs only when a completed code execution call in the same response consumed the fetch result. Token usage is unaffected, because Claude reads the code's output and not those blocks.

Two kinds of result are always returned in full: those from direct fetch calls, and those from code execution calls that paused before completing. The Claude API keeps them so that the agent can send them back in the next request. To limit how much fetched text enters the context, `max_content_tokens` is the relevant parameter.